**My PDF-processing Agent Skill has grown into one huge SKILL.md. What's the simplest way to split it up?**

Use the "high-level guide with references" pattern. It is a form of progressive disclosure, meaning Claude loads detail only when a task calls for it. `SKILL.md` keeps the YAML frontmatter and a brief quick start, and advanced features move into linked files. This example uses Python in its quick start:

````markdown
---
name: pdf-processing
description: Extracts text and tables from PDF files, fills forms, and merges documents. Use when working with PDF files or when the user mentions PDFs, forms, or document extraction.
---

# PDF Processing

## Quick start

Extract text with pdfplumber:
```python
import pdfplumber
with pdfplumber.open("file.pdf") as pdf:
    text = pdf.pages[0].extract_text()
```

## Advanced features

**Form filling**: See [FORMS.md](FORMS.md) for complete guide
**API reference**: See [REFERENCE.md](REFERENCE.md) for all methods
**Examples**: See [EXAMPLES.md](EXAMPLES.md) for common patterns
````

Claude loads `FORMS.md`, `REFERENCE.md`, or `EXAMPLES.md` only when it needs them.